The FlitIQ — FMCSA Carrier Intelligence plugin is an MCP plugin in the Claude marketplace. According to its listing, it gives Claude access to the same data that FlitIQ's web app and iOS app use. That shared data concerns U.S. motor carriers, and using the plugin requires a FlitIQ Pro or Team subscription.